# External Storage in the Claude API

An External Storage is a storage bucket that lives in an organization's own cloud account. The organization attaches it to Workspaces, and Anthropic writes inference data to the bucket from each Workspace it is attached to. The Claude API represents this resource as the `BetaExternalStorage` object, which belongs to the beta organization API.

To look at a single one of these buckets, a client calls Get External Storage:

```
GET /v1/organizations/external_storage/{external_storage_id}
```

The call returns exactly one External Storage in the organization, chosen by the path parameter `external_storage_id`. That parameter is a string. Ordinarily it begins with the prefix `estrg_`, as in `estrg_01SDCCSbTxrXDpWc1phhtcfK`. One exception applies: through Claude Platform on AWS, storage whose `provider_config.type` is `aws` uses its bucket ARN as its ID, so an `estrg_` value is not the identifier in that case.

When the request succeeds, the API answers with HTTP status 200 and a `BetaExternalStorage` object. Anthropic's example response contains nine top-level fields:

- `id`
- `created_at`
- `display_name`
- `provider_config`
- `setup_template_version`
- `status`
- `type`, with the value `"external_storage"`
- `updated_at`
- `user_profile_id`

The bucket and the object are two different things. The bucket sits in the organization's cloud account and receives the inference data. The object that Get External Storage returns is the Claude API's record of that bucket, with its ID, display name, provider configuration, status and timestamps.